**`adaptive` is not an effort value**

In the Claude API, `adaptive` names a thinking mode, the one in which Claude determines when and how much to think. It is not one of the effort levels, so it must never be passed as the value of `output_config.effort`. That field takes a level such as `low`, `medium` or `high`, as in this argument from a Python SDK call to `client.messages.create`:

```python
output_config={"effort": "medium"},
```